Three small bots kept a chess club's online community lively: one wrote match recaps on Claude 2.0, one answered rules questions on Claude 2.1, and one greeted newcomers on Claude Sonnet 3. In late July 2025 all three went quiet together, and the volunteer developer suspected a broken API key.

The cause lay with the models. On July 21, 2025, Anthropic retired Claude 2.0, Claude 2.1, and Claude Sonnet 3, and all requests to those models began returning an error. Since every request to a retired model failed, retrying the calls or issuing a fresh key could not revive the bots. Each bot needed to be pointed at a model that had not been retired. Claude Platform's "Model deprecations" page covers these retirements.